Ten turns into diagnosing a failed build, a CI log-triage tool built on the Claude API hands the chat from Claude Sonnet 5.6 to Claude Opus 5.6 for a second opinion. The logs, instructions and tools are unchanged, yet that request reads nothing from earlier turns and processes everything again.

The cause is how prompt caching is scoped. Caching lets a request reuse the already-processed opening of a prompt, but each cache belongs to one model. An entry written by Claude Sonnet 5.6 is of no use to Claude Opus 5.6, so changing `model` partway through a conversation invalidates the entire cache, even when every other byte matches. Moving `cache_control` markers, which set the points where the prompt is cached, does not help. The tool should choose its model when a triage session opens and send the same `model` value on every later request of that conversation.